To cache a Claude API prompt without marking individual content blocks, a developer can set one option on the request as a whole and have the last cacheable block cached automatically. For `client.messages.create` in the TypeScript SDK, that option is this line, written at the top level of the request object:

```typescript
cache_control: { type: "ephemeral" },
```

Placing `cache_control` there is called automatic caching, and it is the recommended approach to prompt caching.